A confidence of 0.55 or lower is what the StockPilot agent assigns to a forecast it had to work out inline as a rolling mean because delegation was not possible. The aim is to make the reorder-policy skill send the case to a human instead of auto-ordering on an unvalidated figure. The workshop's `forecasting` skill writes the cap as `confidence ≤ 0.55` and applies it when `callable_agents`, which it calls a research-preview feature, is not available.